**To keep follow-up requests small, I trim `tools` down to whichever tool was just called. Is that fine with programmatic tool calling?**

No. Resend the `tools` array exactly as it was on the original request. Programmatic tool calling on the Claude API lets Claude's code call your tools from a code execution container, and the continuation's `tools` matter for two reasons.

First, the paused code resumes only if the code execution tool is still listed:

```json
{"type": "code_execution_20260120", "name": "code_execution"}
```

Second, the definitions you send on the continuation are the ones that Claude and the running code can use for the rest of the turn, so that list has to cover any tool the script or Claude still needs. The feature requires code execution version `code_execution_20260120` or later.